Before approving a new plugin, an enterprise architect at a logistics firm wants to know what actually does the work when an AI agent asks about the company's Informatica data. He is trying to establish whether the plugin has its own exploration logic or passes requests to something from Informatica.

For Informatica Data Exploration, a plugin in the Claude marketplace, the work is done by an Informatica agent. The plugin is an MCP (Model Context Protocol) server that wraps CLAIRE, Informatica's data-exploration agent, which the listing also calls the Claire discovery agent. The server exposes that agent's skills for two purposes: exploring the content of datasets, and exploring mastered entities, the records kept under master data management. In his diagram, the architect can therefore draw the AI agent calling the MCP server, with the CLAIRE data-exploration agent behind it supplying the skills.